**The data volume `mkdir` and `chown` command and its two adjustable parts**

This `mkdir` and `chown` line opens the macOS setup for memory stores in Claude Managed Agents self-hosted sandboxes (beta):

```bash
sudo mkdir -p /System/Volumes/Data/mnt/memory && sudo chown "$USER" /System/Volumes/Data/mnt/memory
```

It creates the `memory` directory and assigns its owner. `"$USER"` expands to your own username, so substitute the worker's username when the worker runs under a different account. The location can change too, provided the path in the `/etc/synthetic.conf` line that defines `/mnt` is changed to match. Anthropic has tested only `/System/Volumes/Data/mnt`.